**Q: Need a `BetaMessage` at the end of a Claude stream, not a `Message`. Which Java helper?**

Use `BetaMessageAccumulator`. The Anthropic Java SDK provides two accumulators, which are helpers that record streamed events and assemble them into a message object. `MessageAccumulator` produces a `Message`, and `BetaMessageAccumulator` produces a `BetaMessage`.

The beta version is used in the same manner as the standard one: you create an accumulator, pass it each event as the stream is processed, and read the accumulated object after the stream ends. In a synchronous stream, that means adding it to the pipeline through `Stream.peek()`. In an asynchronous stream, you call it inside `subscribe()` and wait for completion before reading the result.